**Q: Fusion's `isToolpathValid` says my path is valid, so it's safe to use for machining time, isn't it?**

Not on that basis alone. The CAD adapter reference in the Claude for Manufacturing plugin notes that `isToolpathValid` only says the path can be cut, and that a path reported valid has cut the wrong region of a part. The reference verifies each operation by geometry instead. Toolpath points are read after generation and tested against the operation's intent: outside the boss for a profile, inside the pocket boundary for a pocket, and within the hole radius for a bore. The record per operation holds the points read, how many satisfy the intent, and pass or fail. A failed operation is fixed or dropped, never timed.